**How locked in are we once we pick sharing settings for skills and projects in Claude Enterprise? I'm nervous about choosing wrong.**

Not very. Most of the settings behind your posture (who may create, share, and scale customizations) can be reversed freely. A change applies from the moment you make it and leaves no undo work. Loosening costs nothing, since members simply gain room to build and share.

Tightening deserves more thought, because two settings treat existing content in opposite ways. Switching off "Public projects" reaches back and makes public projects private, and they remain private if you re-enable it. A stricter Publishing value leaves already published items in the organization library until an Owner removes them.